A release manager would like a running picture of system health, but she dreads a bot that posts "all clear" every few minutes and spends tokens doing it.

Anthropic's oncall-kit deliberately has no polling status service. What it offers instead is an optional weather routine. A deterministic cadence guard sits in front of an event-gated compose step: the guard decides whether a firing does anything, and a post goes to the channel only when one of the weather skill's gates fires. The schedule fires often, but most firings are a two-read early exit that posts nothing and costs a few hundred tokens.

The channel hears only about events, and the report page absorbs everything else. The kit's `templates/routines.md` marks this routine opt-in and says to read its cost paragraph first. If she turns it on, she reads the report page for the full picture and the channel for events.